A Project in Claude keeps decisions, quotes and progress organized during long-running work such as a renovation. The user adds material like the style guide, material choices and budget decisions to the project's files. With those files in place, the user can ask Claude questions weeks later without re-explaining everything about the renovation.